**Worked example: two Claude Code launches from the shell**

A developer wants British spelling checked in the Claude Code prompt and adds this to `~/.claude/settings.json`:

```json
{
  "spellcheck": {
    "enabled": true,
    "checker": "hunspell",
    "language": "en_GB"
  }
}
```

No underlines appear, so the first launch is for diagnosis:

```bash
claude --debug
```

With spell checking still on, she types a word, then opens the debug log at `~/.claude/debug/<session-id>.txt` and reads the `[spellcheck]` lines. One line would list the programs Claude Code looked for and didn't find, had the checker been absent. In her log it names the program that was started, so hunspell is present. Later lines explain why checking stopped, and hers report a missing dictionary.

That error means the checker holds no dictionary for the `language` value, here `en_GB`. Had she left `language` unset, it would have meant that no default dictionary exists. She can install the dictionary or point `language` at one she has, and she installs it.

The second launch passes a task copied from a chat message as a command-line argument:

```bash
claude "fix the login bug"
```

The copied text happened to carry a zero-width space, one of the Unicode characters a terminal draws as nothing. For a prompt given on the command line, Claude Code strips such characters, shows a notice and sends the cleaned version. Had the cleaned prompt begun with `/`, Claude Code would have put it in the input box for her to review and send.